A smart-home voice hub supports lights, locks, thermostats, sprinklers and dozens of other devices. Its backend guesses which device tools each utterance needs and rebuilds the tool list per request, so Claude's prompt cache keeps missing: modifying tool definitions invalidates the tools, system and messages caches.

The Claude API supports on-demand loading that leaves the cache intact. The developer keeps a small set of always-loaded tools, cached with `cache_control` on the last one, and marks the others with `defer_loading`. Deferred tools aren't part of the system-prompt prefix. When Claude discovers one through tool search, its definition is appended inline to the conversation history as a `tool_reference` block.

Because the prefix isn't touched, a household can move from dimming lamps to watering the lawn with the same cache hit on every turn.